Predictive Site Ranking, part of Medidata's MCP, ranks clinical trial sites on three kinds of input: indication, past performance, and various study criteria. Medidata's plugin listing in the Claude marketplace describes this ranking as the way Intelligent Trials customers predict, during protocol planning, which sites align with their enrollment goals.